**Right now I create a Managed Agents session and then make a second call to attach my CSV. Can those be collapsed into one request in Java?**

Yes, as long as the file is already uploaded. Put it in the create params with `.addResource(...)`, and the Claude Managed Agents session begins with the file mounted:

```java
var session = client.beta().sessions().create(SessionCreateParams.builder()
    .agent(agent.id())
    .environmentId(environment.id())
    .asyncTools(BetaManagedAgentsSessionAsyncToolsEnabledParams.builder().build())
    .addResource(BetaManagedAgentsFileResourceParams.builder()
        .fileId(file.id())
        .mountPath("/data.csv")
        .build())
    .build());
```

The `file` variable is the result of `client.beta().files().upload(...)` in the Anthropic Java SDK, and `.mountPath("/data.csv")` sets the path it is mounted at. The agent must exist beforehand: create it once, store its ID, and pass that ID to each new session.